**Depth, concurrency, and spend limits for subagents (Claude Agent SDK)**

The Claude Agent SDK has three limits on subagent growth: depth (how deeply subagents nest), concurrency (how many run at once), and spend (how much the whole query costs). Depth and concurrency are environment variables set through the `env` option, while spend is a query option. They work this way in TypeScript SDK v0.3.219 and Python SDK v0.2.127 and later, the releases bundling Claude Code v2.1.219 or later. On earlier releases, some limits are missing or default differently, so upgrade before relying on them to bound a run.